Beta headers are the Claude Platform mechanism for opting in to functionality early. They give a developer access to experimental features and new model capabilities before those become part of the standard API. One example is `managed-agents-2026-04-01`, the header required for outcomes in Claude Managed Agents, a beta feature in which an agent session keeps iterating until a grader confirms that its work meets a rubric.